Seeing a Code session in Claude Desktop compact near 400K tokens on `bedrock/us.anthropic.claude-opus-5` through an LLM gateway is expected from version 18.19841.1 on. The same holds for any ID containing the name of a current, natively 1M model, though scheduled tasks and some other sessions run larger before summarizing. Earlier versions instead compact these models near the session's assumed context window. The 400K figure comes from a default that Anthropic tunes per model, the auto-compact window.